**Retiring a Claude Managed Agents environment**

As long as any session still references a sandbox definition, that definition cannot be deleted. The gentler option is to archive it, which freezes it as read-only without stopping the sessions currently running there. Naming has a rule of its own: no two such definitions in the same organization and workspace may share a `name`. These rules, together with the list and retrieve operations, describe how environments are managed in Claude Managed Agents, Anthropic's hosted agent harness.